**Worked example: predicting a Claude Code status line payload**

Claude Code hands a status line script its session data as JSON on stdin. Given a session's setup, you can work out which optional fields the script will find.

**Setup.** Dana created a linked worktree with `git worktree add` and launched Claude Code inside it with the `--agent` flag. The repository has an `origin` remote. She isn't in a Claude Code worktree session, vim mode is off, and her model supports the reasoning effort parameter. She has given the session no name, no AI-generated title exists yet, and the session goes by the default display name `my-app-3f`.

| Field | Result | Reason |
| - | - | - |
| `workspace.git_worktree` | Present | It requires a current directory inside a linked git worktree. |
| `workspace.repo` | Present | It requires a git repository with an `origin` remote. |
| `worktree` | Absent | It is sent only during a worktree session. |
| `agent` | Present | It requires `--agent` or configured agent settings. |
| `effort` | Present | It requires model support for the effort parameter. |
| `vim` | Absent | It requires vim mode. |
| `session_name` | Absent | A default display name doesn't populate it. |

**Change one: a name.** Dana runs `/rename`, and `session_name` appears. Using `--name`, or the arrival of an AI-generated title, would also have produced it.

**Change two: a worktree session.** The `worktree` object is now sent, with `name`, `path`, `branch`, `original_cwd` and `original_branch`. If the worktree is hook-based, `branch` and `original_branch` may be left out, so her script still checks for those two before printing them.